When her fantasy character name generator gets a reply with nothing to display, its developer simply calls the Claude API again and hopes for words. The app uses Claude Fable 5.2 with a small `max_tokens`, and the empty replies end with `stop_reason: "max_tokens"` after a `thinking` block.

Repeating the call leaves the cause in place: on Claude Fable 5.2, thinking tokens and text tokens draw on the same `max_tokens` cap. Two changes address it. She can raise `max_tokens` so the model has room to think and still write the name. Or she can choose a lower effort level, since the effort parameter, which defaults to `high`, controls how deeply the model thinks.

Adding a prompt line that asks for less thinking isn't a third fix. Such a line doesn't keep Claude Fable 5.2 from thinking at `medium` effort and above.